Inline markdown and an uploaded file are the two ways to hand scoring criteria to a session. If the same criteria will be reused across sessions, upload them through the Files API and refer to the file by its ID. Otherwise the markdown can be passed directly as text. In Claude Managed Agents (beta), both choices land in the `rubric` field of the `user.define_outcome` event, which defines the target result. Inline text uses `type` `"text"` with `content`, and the uploaded version uses `type` `"file"` with `file_id`:

```json
{
  "type": "user.define_outcome",
  "description": "Build a DCF model for Costco in .xlsx",
  "rubric": { "type": "file", "file_id": "file_01..." },
  "max_iterations": 5
}
```